**Comparison: Three Skills and Their Stated Limits in Discord Messages Skills by Automations.app**

Several skills in Discord Messages Skills by Automations.app are described both by what they produce and by what they stay away from. The plugin appears in the Claude marketplace as a set of independent writing skills from Automations.app, made for use with Discord. Discord has no affiliation with it and neither sponsors nor endorses it.

| Skill | What it produces | What it avoids |
|---|---|---|
| `discord-channel-thread-replies` | Concise in-context replies, thread starters, Q&A prompts and topic redirects | Unwanted pings |
| `discord-feedback-poll-design` | Neutral feedback prompts, poll questions and interpretable follow-ups | Coercion, identity collection and fake engagement |
| `discord-community-reporting` | Summaries of authorized aggregate communication outcomes, plus suggested editorial improvements | Member profiling and private scraping |

The three differ in purpose. The reply skill serves a conversation that is under way or about to begin, and its description adds that it preserves context while drafting. The poll skill prepares questions for the community to answer, with neutrality as its defining quality. The reporting skill looks back at how community communication turned out.

Two conditions in the reporting skill's description narrow its input. The outcomes it summarizes are aggregate, meaning they describe the community's communication as a whole, and they are authorized. From that material it also proposes editorial improvements.

The poll and reporting skills share a concern with individual members: the first does not collect identities, and the second does not profile members or scrape private material.